**Quoted sheet names in cross-sheet references**

Single quotes around a sheet name are required in a cross-sheet reference whenever the name contains a space, as Anthropic's xlsx skill notes in its list of openpyxl gotchas. The skill's example points to cell B5 on a sheet called Assumptions Inputs:

```
='Assumptions Inputs'!$B$5
```

Leaving the quotes off makes the reference evaluate to `#VALUE!`.